After the tools team retitled a plugin from `formatter` to `code-formatter`, the help desk lead, Sandra, got two kinds of reports. Contractors saw a message once. Staff on company-configured laptops see it again and again.

Both outcomes come from the `renames` map in the Claude Code marketplace's `marketplace.json`, which maps old plugin names to new ones. For a user with the old name enabled, the plugin loads under its new name. `claude plugin list` and the plugin's details under `/plugin` show `Renamed to "code-formatter" in the "your-marketplace" marketplace` once. Claude Code rewrites the old key in `enabledPlugins` and `pluginConfigs` in the user, project, and local settings scopes.

Managed settings are the exception. A plugin enabled there still loads under the new name, but Claude Code can't rewrite managed settings, so the notice recurs. Sandra asks an admin to update `enabledPlugins` there.